# Design note: passing safeguards through an LLM gateway for Claude Desktop on 3P

**Audience.** Engineers who run the self-hosted gateway that Claude Desktop on third-party (3P) uses to reach Claude models.

**Background.** Server-side Auto mode checks let the model provider check risky actions. They are controlled by the key `inferenceGatewayAutoModeServerChecks`, which is deprecated in favor of the **Allow Auto mode** setting. The gateway sits between the app and the provider, so the checks depend on what it relays.

**Traffic to expect.** While the key is on, two kinds of request carry extra data: Auto requests and Claude tab Manual requests. Each includes an `anthropic-beta` value and `safeguards`, which holds session details such as rules, folder paths and a user name. The set of senders can grow. Anthropic will at some point end a built-in check that reviews risky actions, and after that other modes can send the same data for browser actions, wherever Auto mode is allowed. A gateway should therefore not assume that only those two request types carry it.

**Pass-through requirements.**

| Direction | Must pass unchanged |
|---|---|
| App to provider | the `anthropic-beta` value, `safeguards` |
| Provider to app | `safeguard_results`, tool-use IDs |

**Failure mode.** Without the built-in check, a result that the gateway drops can block actions that are safe.

**Fallback.** If messages fail, the administrator turns off both `inferenceGatewayAutoModeServerChecks` and **Allow Auto mode**, and users restart. The fallback has a cost: Manual shell commands in the Claude tab receive no check while `inferenceGatewayAutoModeServerChecks` is off.